Exit code 1 is how an `ant` CLI command ends when the Claude API returns an error. Before exiting, the CLI prints the request's method and URL along with the response status, followed by the response body. Every part of that report is written to stderr, the standard error stream. For a request about a missing agent, the opening line reads:

```text
GET "https://api.anthropic.com/v1/agents/agent_011CZZVDfwpymJkThABEftc3": 404 Not Found
```